Running a high volume of work at low cost without giving up quality drew users of the sales outreach platform Clay to one Claude model in particular. Clay Software Engineer Adam Eldefrawy claimed that it let users scale and handle much more volume "a lot more cheaply than any other model." Anthropic's case study says Clay users took to the Claude family quickly, and the model they favored most was Claude 3 Haiku.